Tomás is building a small HTTP wrapper so that his colleagues at a publishing house can remove retired revisions of their editing skills. While defining the function signature, he has to decide which header values callers must supply and which they may leave out.

For the Claude API's Delete Skill Version endpoint, `DELETE /v1/skills/{skill_id}/versions/{version}`, two headers are listed, and both are optional strings: `anthropic-version` and `anthropic-workspace-id`. His wrapper can therefore treat them as optional arguments and add each one only when a value is given. A request against `api.anthropic.com` that sets the first of them looks like this:

```bash
curl https://api.anthropic.com/v1/skills/$SKILL_ID/versions/$VERSION \
    -X DELETE \
    -H 'anthropic-version: 2026-10-21' \
    -H "Authorization: Bearer $ANTHROPIC_API_KEY"
```

The Claude Platform on AWS form of the same call sends both `anthropic-version` and `anthropic-workspace-id`.